**I'm new to this and inherited a Claude Enterprise MCP tunnel running on Docker Compose across a few hosts. It doesn't use a server certificate of our own. Which machine do I log in to for the CA fingerprint, and what do I type?**

Log in to the first host, since hosts were added to this install, and change to the deployment directory. The certificate authority (CA) file there is `data/ca.crt`. Run:

```bash
sudo cat data/ca.crt | openssl x509 -noout -fingerprint -sha256 | cut -d= -f2 | tr -d : | tr A-F a-f
```

The result is 64 hexadecimal characters, which identify the install's CA under **Certificates** on the tunnel's page. Should the install be on a release before 3.0.0, request the fingerprint from your Anthropic account team.